**When a drawing references a datum but does not identify it**

A drawing may cite a datum in a feature control frame and never show which feature it refers to. Claude is told to assign such a datum from the dimension scheme and raise it as a question at Gate 3, where the estimator reviews the geometry estimate. The mark it carries is `inferred`, in contrast to `stated`, which is reserved for datums whose feature the drawing does identify. The rule comes from the design step of rfq-to-quote, a skill in the Claude for Manufacturing plugin.